**Keeping Claude's Read tool out of a credential folder**

To prevent Claude's Read tool in Claude Code from opening your AWS credentials, add a permission deny rule such as `Read(~/.aws/**)`. The rule is needed because the Read tool is not a sandboxed shell command. Unsandboxed retries, hooks, and MCP servers, including those of a trusted repository, can likewise read such folders, as can everything else running outside the sandbox. Only sandboxed commands are covered by the Bash sandbox's default hidden-credentials list, available on macOS, Linux, and WSL2 from v2.1.341.